A junior analyst has been given a dozen companies to follow. Her manager expects her to know when each one reports results, what executives said on the last call, and whether insiders or large funds have been changing their positions.

The Alpha Vantage MCP Server, available for Claude in the Claude marketplace, covers each of those duties. It can ingest earnings call transcripts, which give her the executives' words. It tracks earnings calendars and IPO calendars, so she can see upcoming reports and initial public offerings. It monitors insider transactions and institutional holdings, which addresses her manager's question about who is buying, selling or holding. The server also lets her review stock splits and dividends, two further corporate events that belong in her notes on each company.